The Financial Summary of the Corp Dev (corporate development) tear sheet, produced by the S&P Global tear-sheet skill, displays three fiscal years. The skill nonetheless tells Claude to pull four years of data, and the earliest year is used only to compute year-over-year (YoY) growth. Segment revenue follows a similar logic on a shorter span: Claude pulls it for the last two fiscal years, because two years are needed to calculate YoY growth.